A newly hired estimator at an extrusion plant ran a customer request through Claude on Tuesday and expected a finished quote that afternoon. The work stopped at drafted questions and a provisional recommendation, and the customer's reply arrived on Friday. He wonders whether to start over.

According to the `customer-inquiry-intake` skill in the Claude for Manufacturing plugin, the chain from request for quote (RFQ) to quote does not run in one sitting. The skill's steps 1–6 happen on arrival. It then pauses while the customer's answers are pending, which often takes days and is usually the longest single stretch in quote turnaround.

The inquiry is treated as resumable state, not one pass. Friday's answers re-enter at step 2, extraction, as a revision of the same inquiry, and the bid/no-bid recommendation is re-scored.